Claude Mythos 5.2 is documented on two Claude Platform pages whose titles name Claude Fable 5.2. "What's New in Claude Fable 5.2", at `https://platform.claude.com/docs/en/models/fable-5-2/whats-new-fable-5-2.md`, holds capabilities, API changes and availability. "Prompting Claude Fable 5.2" holds prompting advice. Each of the two pages applies to Claude Fable 5.2 and Claude Mythos 5.2 alike.